**Questions and answers: reading Cube data from Claude**

*What is Cube?*
In its Cube Software listing in the Claude marketplace, Cube describes itself as an agentic FP&A (financial planning and analysis) platform that helps finance teams shape what happens next.

*What links Claude to it?*
The link is the Cube MCP server, where MCP means Model Context Protocol. The listing states that Claude works directly on the customer's governed Cube data, so answers and changes draw on the definitions, models and numbers that the team already trusts.

*Which tools have names beginning with `list_`?*
There are five of them: `list_companies`, `list_connections`, `list_dashboards`, `list_planning_tables` and `list_tags`.

*Which tools retrieve information?*
Ten tools begin with `get_`. Going by their names, two concern the structure of the model, `get_chart_of_accounts` and `get_dimension_children`. Three have names ending in "data": `get_financial_slice_of_data`, `get_drilldown_data` and `get_planning_table_data`. Three more refer to a syntax or schema: `get_formula_syntax`, `get_planning_table_schema_options` and `get_widget_settings_schema`. The last two are `get_dashboard` and `get_change_history`.

*Do the `list_` and `get_` tools cover the same objects?*
In two cases they do. Dashboards have both `list_dashboards` and `get_dashboard`. Planning tables have `list_planning_tables` alongside the two `get_planning_table_` tools. Companies, connections and tags each have a `list_` tool, but no `get_` tool in the marketplace listing carries their name.